An agent loses everything it learned each time a session is closed, according to the description of one Code with Claude workshop, and that loss is the problem the workshop takes on. Anthropic's Sam Jiang leads it, and it runs for 45 minutes, in the 12:00 – 12:45 slot of the schedule. The workshop is titled "Agents that remember."